A harness that fails to evolve alongside model intelligence leads the agent to break down, Anthropic argues, and its example is a fix that outlived its problem. Context resets, which Anthropic had added to its agent harness, became mere overhead on Claude Opus 4.5 because the behavior they addressed had disappeared. They were introduced for Claude Sonnet 4.5, where an agent approaching the end of its context would hurry to wrap up and cut its work short with room still remaining. That pattern is called "context anxiety."